To show what a complete estimate looks like before an estimator has ruled on it, Anthropic's claude-for-manufacturing plugin supplies sample data for part PN-4471-B Rev 2, modelled in Fusion from its drawing (`geometry_path: C2`). After the header, the YAML runs through eleven blocks in order: `model`, `stock`, `datums`, `features`, `setups`, `operations`, `tolerances`, `unreadables`, `questions_for_estimator`, `cost_down_proposals` and `approval`. The last block has `status: draft`, with `by`, `at` and `note` all null. This is the worked example of the geometry estimate contract.